**How `x-mcp-header` values are extracted**

`x-mcp-header` marks a property in a tool's `inputSchema` whose value a Model Context Protocol (MCP) client mirrors into an `Mcp-Param-{name}` header on Streamable HTTP (revision 2026-07-28). The client reads the instance value at the exact path of the annotated property, meaning the chain of `properties` keys that leads to it. If the call arguments hold no value at that path, the header is omitted. With `"x-mcp-header": "Region"` on a top-level `region` property, these arguments produce `Mcp-Param-Region: us-west1`:

```json
{ "region": "us-west1", "query": "SELECT * FROM users" }
```